An operations analyst named Farida has one change to make on an existing team area in her company's Claude platform account: where copies of transcripts are sent. She worries that leaving the neighboring settings out of her request will wipe them, and considers sending them as `null` to signal "no change."

The beta Workspaces API on the Claude platform covers this with `BetaInferenceDataPrivacyUpdateParam`. The object carries changes to where the Workspace's retained inference data and transcript copies go, and to whether Anthropic's human review applies. Two rules govern it: "An omitted member is unchanged; a member cannot be null."

Leaving a member out is therefore the way to preserve it, and `null` is not allowed. Farida includes only the member that she is changing, omits the rest, and the omitted settings stay as they were.